At the start of a session in a podcast-planning assistant, nobody knows whether the host will brainstorm quickly or wander off to record. The developer wants to pick how long the growing conversation stays stored and change that choice later.

Prompt caching on the Claude API keeps a repeated prompt prefix for 5 minutes or 1 hour, and only one direction of change is cheap. In Anthropic's tests of October 21, 2026, on Claude Fable 5.1, Claude Opus 5.5, Claude Sonnet 5.5 and Claude Haiku 5.5, a 5-minute request on a conversation cached at 1 hour read everything and wrote only its new turn (12 of 12). The first 1-hour request that added a turn to a conversation cached at 5 minutes read nothing and wrote the whole prompt at the 1-hour price (55 of 55). If the duration may change, begin at 1 hour and step down.